`ZoomMtg.i18n.onLoad` takes a callback that runs once the language has loaded in the Zoom Meeting SDK for Web, and it is where `ZoomMtg.init()` belongs. The troubleshooting guide in the Zoom plugin from Anthropic's knowledge-work-plugins repository explains that calling `init()` before the language has loaded makes the SDK hang or the UI show the wrong language. Its fix loads the language first and initializes afterwards:

```javascript
ZoomMtg.i18n.load('en-US');
ZoomMtg.i18n.onLoad(() => {
  // ONLY init after language is loaded
  ZoomMtg.init({ ... });
});
```